**JSON output from Claude Code hooks**

JSON output is the structured way for a Claude Code hook to respond. A hook is a user-defined handler that runs automatically at a specific point in a session. Rather than exiting with code 2 to block, the hook exits 0 and prints a JSON object to stdout. Claude Code then reads specific fields from that object to control its behavior. Among them is decision control, which lets the hook block an action, allow it, or escalate it to the user. Exit codes alone can only block or stay silent.